`mcp-tunnel-cert-renew` is the CronJob that runs server certificate renewal on a Helm install of the Claude Enterprise MCP tunnel stack, for the setup token and your own CA options. Configure alerts on its failed Jobs. The name assumes the install is called `mcp-tunnel`; an install with a different name uses that name in its place.